**Why `stop.wait(timeout=10)` in place of a sleep?**

*Reading Anthropic's Python example loop for Claude async tools. The fake test runner is meant to pause for 10 seconds, yet it waits on an event. What does that buy?*

It makes the background work stoppable. The loop and the slow tool share one `threading.Event`:

```python
import threading

stop = threading.Event()


def run_tests(package: str) -> str:
    if stop.wait(timeout=10):
        raise RuntimeError("The test run was stopped.")
    return f"{package}: 227 passed, 1 failed (test_login)"
```

If nothing sets the event, the wait times out after 10 seconds and the stand-in returns its fixed summary. If the event is set, the function raises `RuntimeError("The test run was stopped.")`. Halting the thread is only part of stopping, because a complete Messages API loop also ends each call that it stops.